# How to move a Microsoft Foundry setup to Claude Code 2.1.332

Claude Code 2.1.332, released November 25, 2026, changed several model defaults for Microsoft Foundry. Run `claude --version` to see which version is installed, then work through these steps.

**1. Provide the new default model.** The release made Sonnet 5.5 the default on Foundry. Either deploy `claude-sonnet-5-5`, or point Claude Code at a model you have already deployed:

```bash
export ANTHROPIC_DEFAULT_SONNET_MODEL="<a model you have deployed>"
```

**2. Check what your aliases mean.** An alias is a short name such as `sonnet` that stands for a specific model. On Foundry, 2.1.332 moved `sonnet` to Sonnet 5.5 and `opus` to Opus 5.5. Google Cloud's Agent Platform got the same `sonnet` change, while `sonnet` on Amazon Bedrock stayed at Sonnet 4.5.

**3. Look for pins to retired models.** Claude Sonnet 4, Opus 4 and Opus 4.1 started to count as retired on Foundry. A pin to any of the three produces a warning that the model was retired, and step-downs to older models stop above them.

**4. Expect a fallback rather than an error.** With `--model default` or a Default pick, the release changed Claude Code to move to an older model when the default one isn't available, where it previously stopped with an error. In auto mode, it moves only to a model that auto mode accepts.

**5. Decide on the starting mode.** Terminal and VS Code sessions moved to Sonnet 5 or Sonnet 5.5 on Foundry, Bedrock Mantle and Agent Platform began starting in auto mode when no mode is set. To stop that, set `disableAutoMode` to `"disable"`.